**Where do `sk-ant-admin` keys come from?** *New hire here. I was asked to automate workspace housekeeping for our Anthropic organization, and an old script expects a key with that prefix. None of my keys look like that.*

That prefix marks an Admin API key, the credential for Anthropic's organization-management endpoints under `/v1/organizations/*`. Organization admins create these keys in the Claude Console, so ask one of your admins.

A second kind of key also works on most Admin API endpoints: an organization-scoped API key linked to a user or a service account. A workspace-scoped key is not accepted there, except on `GET /v1/organizations/me`.

"Most" leaves a few gaps. Service accounts, federation issuers and federation rules reject every API key and require an `org:admin` OAuth token, as do requests that create, change or delete a telemetry destination.